The archive step after a move off `runc` has a cost in self-hosted Claude Managed Agents on Kubernetes. `runc` is the standard container runtime, and sessions from before a move to gVisor or Kata go on running under it. Archiving those sessions ends them, and it also deletes their `/workspace` volumes. The sequence is therefore fixed: copy out every file that you need, and archive the sessions afterward.